A health software company's developers use Claude Code and Cowork in local mode under Anthropic's HIPAA configuration. Its Owner now wants the recruiting team to tag Claude in Slack like a colleague and plans to set that up in the same Claude organization.

The product he wants is Claude Tag, offered on Team and Enterprise plans, but it isn't available in a Claude organization that has Anthropic's HIPAA configuration applied to Claude Code and Cowork in local mode. The route is to ask the account team about a separate Claude organization, without that configuration, to hold the Slack pairing (the link between the Slack workspace and Claude). Pairing needs an Owner or Primary Owner of that separate organization, since Owner status elsewhere doesn't apply. Claude Tag is still not a HIPAA-eligible service under Anthropic's Business Associate Agreement, so protected health information must not be submitted to it.